**Identifying a piece of context data and its format in MCP**

To ask a server for one particular piece of data, an AI application needs an identifier that belongs to nothing else. To handle what comes back properly, it helps to know the content's format. Resources in the Model Context Protocol (MCP) cover both needs. The identifier is a unique URI, for example `file:///path/to/document.md` or `calendar://events/2027-06`. The format can be stated through a MIME type, which a resource may declare.